A café owner wants ten posts with four design options each and can't see why that would strain anything. The gotchas file for the social-content-engine skill, in Anthropic's small-business plugin, lays out the arithmetic. According to the file, Canva caps API usage at 100 requests per minute per token, and each design costs about 5 calls, covering autofill, export and polling. A 10-row campaign with 4 candidates (alternative designs) per row generates 40 designs and about 200 API calls. Running requests in parallel makes the math worse. In the file's bad example, firing 4 candidates × 8 rows in parallel produces about 160 API calls in 90 seconds and a `RATE_LIMIT_EXCEEDED` error on post 5.